A first Python test of Claude Models on Google Cloud (Google managed) takes three steps: import the client, build it for a project on the global endpoint, and call `messages.create`. Authentication comes from Application Default Credentials. Expect a 403 error from Claude Opus 5.6 unless zero data retention is approved for it or the project has data sharing on. The client class is `AnthropicVertex`:

```python
from anthropic import AnthropicVertex

project_id = "MY_PROJECT_ID"
region = "global"

client = AnthropicVertex(project_id=project_id, region=region)

message = client.messages.create(
    model="claude-opus-5-6",
    max_tokens=1024,
    messages=[
        {
            "role": "user",
            "content": "Hey Claude!",
        }
    ],
)
print(message)
```